**`grading.json` and isolated runs in skill-creator**

`grading.json` holds the grading results of the skill-creator plugin for Claude Code. The plugin checks each assertion against the output of a run and writes pass or fail, with evidence, to this file. The runs themselves are isolated: skill-creator spawns one subagent per test case, so each run starts with a clean context. It also records the token count and duration of the runs.